**ClaudeExample**

`Examples/ClaudeExample` is a runnable command-line target in the repository of `ClaudeForFoundationModels`, Anthropic's beta Swift package for using Claude through Apple's Foundation Models framework. It streams one chat turn through `LanguageModelSession` to the terminal and shows token usage at the end. Running it requires a macOS 27 host.

```sh
ANTHROPIC_API_KEY=<key> swift run ClaudeExample "What should I see in Kyoto?"
```

Passing `--search` enables server-side web search for that turn:

```sh
ANTHROPIC_API_KEY=<key> swift run ClaudeExample --search "Top spaceflight news this week?"
```